**`POST /v1/messages/batches/{message_batch_id}/cancel`**

`POST /v1/messages/batches/{message_batch_id}/cancel` cancels a batch in the Claude Message Batches API. A batch may be canceled any time before processing ends. Once cancellation is initiated, the batch enters a `canceling` state. During that state, the system may complete any in-progress, non-interruptible requests before it finalizes the cancellation.

```
POST /v1/messages/batches/{message_batch_id}/cancel
```